**Q: One of my matters has no email address for the outside lawyer in the log. My understanding is that oc-status still gives me a written draft, just not one in Gmail. Correct?**

Correct. In the litigation-legal plugin from anthropics/claude-for-legal, the oc-status skill tells Claude that a Gmail draft needs an email address, so when `outside_counsel.email` is null the Gmail draft is skipped, but the markdown draft is still produced. Another skip rule works differently: matters that had a status update in the last 10 days are skipped, because there is no need to re-ping outside counsel so soon. A missing address therefore costs you only the Gmail copy of the draft.